# Decision guide: where to add a Claude Code plugin marketplace hosted on GitHub Enterprise Server

Team and Enterprise organizations can host Claude Code plugin marketplaces on GitHub Enterprise Server (GHES), their self-managed GitHub instance, to distribute internal tooling. The marketplace is structured exactly like one on github.com. What varies is the surface where it is added, which decides how installation happens and whose credentials are used.

**Do developers already have git access to the GHES host from their machines?** Then the Claude Code CLI or desktop fits. Claude Code clones the marketplace repository with the git credentials already on the machine.

**Should developers get it without adding it themselves?** Put it in the `extraKnownMarketplaces` managed setting. Claude Code registers the entry and then clones with the machine's existing git credentials, so each person still needs git access to the host.

**Should users need no credentials at all?** Add it in the claude.ai organization plugin settings. Anthropic's backend fetches the repository and keeps it synced through the GitHub App created in the admin setup. Once it is added, nothing is required per user.

**Is one person adding it for themselves on claude.ai?** User settings work, provided that person's own GitHub Enterprise account is connected to Claude. Anthropic's backend fetches the repository through the submitting user's connection.

**Will it be installed from a cloud session?** Avoid that. The clone happens in the session sandbox, where a GHES host other than the one holding the session's repository is not reachable. Git credentials in the sandbox are scoped to the session's repositories, so installs from the same instance can fail too. Pick the CLI, managed settings or claude.ai.